Sometimes deleting a Claude Code background session leaves worktree cleanup incomplete: Claude Code, or your own `WorktreeRemove` hook, began removing the session's isolated checkout and didn't finish. Secure your work first by pushing commits you care about and copying wanted files out of the directory, and only then carry out the instructions Claude Code printed. Background sessions are conversations that run without a terminal attached, deleted through agent view (research preview) or `claude rm`. The message that reports this incomplete cleanup reads `Worktree not removed`.